**Two routes to Claude Code in an organization**

An organization that adopts Claude Code first decides who serves the model. One route goes straight to Anthropic, through Claude for Teams, Claude for Enterprise or the Anthropic Console. The other route goes through a cloud provider, such as Amazon Bedrock, Claude Platform on AWS, Google Cloud's Agent Platform (formerly Vertex AI) or Microsoft Foundry.

What this choice settles is where model inference runs, meaning where the model processes requests and produces its responses. It does not answer a different question, which is how to run Claude Code cloud sessions on compute that the organization operates itself. Self-hosted environments cover that case.

For most organizations the recommended answer is Claude for Teams or Claude for Enterprise. A single subscription gives each team member both Claude Code and Claude on the web, billing is centralized, and there is no infrastructure to set up. The cloud provider options matter when an organization has specific infrastructure requirements.

Claude on the web is a real dividing line. Claude for Teams and Claude for Enterprise include it, and the other five options named above do not: Anthropic Console, Amazon Bedrock, Claude Platform on AWS, Google Cloud's Agent Platform and Microsoft Foundry.

Prompt caching is not a dividing line. It is enabled by default for Claude Code on Teams and Enterprise, on the Console, and on each of those four cloud options, so its default state gives no reason to prefer one deployment over another.